**Memory tool: which models? ZDR? HIPAA?**

Claude's memory tool, which lets Claude store and retrieve files across conversations, is available on every model through the Messages API. That includes `claude-opus-5-6`, `claude-sonnet-5-6` and `claude-haiku-5-5`.

It is eligible for zero data retention (ZDR), with restrictions that apply to Covered Models. It is also eligible for HIPAA readiness. The applicable endpoint is `/v1/messages` with the `memory` tool.

Memory storage is client-side: your application keeps the files, and you control their retention.

The tool is stable on the Claude API, Amazon Bedrock, Amazon Bedrock (bedrock-runtime), Claude Platform on AWS, Claude Models on Google Cloud (both Anthropic managed and Google managed) and Microsoft Foundry.